**Must a feature stay identical when it moves from an MCP extension into the core protocol?**

No. The core version is permitted to behave differently from the extension, as long as every protocol revision ends up with a single defined behavior. For that reason the promoting proposal is required to spell out the differences, and also to cite the repository and location of the extension. Both Beta and Stable extensions are eligible. SEP-3392, the Model Context Protocol's Extension Lifecycle process created on 2026-09-25, assigns this promotion to a Standards Track SEP.